**Why Box did not build its own document generator**

Box is a large software company based in North America. Its platform securely connects enterprise content to AI so that organizations can manage files and automate business processes. According to Anthropic's case study on Box, the company's agent, called the Box Agent, gained the ability to create documents through Anthropic's Skills API on the Claude Platform.

The demand came from users. Early customers of the Box Agent consistently asked for it to generate presentations, documents and other file formats. Box considered building that capability itself and decided it made no sense in terms of timing, effort or focus. An in-house version would have required a distributed code-execution environment across Box's data centers, and it would have had to meet the 5-nines reliability bar (99.999%) that Box's customers expect. The Box team put the cost of that path at months of engineering time.

Anthropic's pre-built skills for PowerPoint, Excel, Word and PDF offered an alternative. The case study describes them as packaged expertise. They encode what makes a slide visually appealing, how an analytical spreadsheet should be structured, and how to make complex edits to a Word document cleanly.

Darryl Sladden, Staff Product Manager for AI at Box, explained the division of labor this way: "Box's strength is in how enterprise content is managed, governed, and put to work. The intelligence to make a good slide is a different problem, and it's one Anthropic has already solved."